Which part of a Claude Messages API request sits at the base of a cached prefix? Tool definitions do. The system prompt is layered on top of them, and the conversation is layered on top of both. A breakpoint (`cache_control`) at the end of the system prompt consequently covers the tools too, but not the conversation that follows. Claude prompt caching creates prefixes in this hierarchy, named by the request fields `tools`, `system` and `messages`, in that order.